**Comparing the Inputs to an Initiation Report**

Task 5 of the initiating-coverage skill, from the equity-research plugin in Anthropic's anthropics/financial-services repository, assembles `[Company]_Initiation_Report_[Date].docx` out of earlier work. Step 1 of its workflow has Claude verify five files, which differ in origin and format.

| File | Origin |
|---|---|
| `[Company]_Research_Document_[Date].md` | Task 1 |
| `[Company]_Historical_Financials_[Date].xlsx` | Task 1 |
| `[Company]_Financial_Model_[Date].xlsx` | Task 2, with Task 3 tabs |
| `[Company]_Valuation_Analysis_[Date].md` | Task 3 |
| `[Company]_Charts_[Date].zip` | Task 4 |

The content reuse strategy treats the material in three ways.

| Content | Share of report | Treatment |
|---|---|---|
| Task 1 research | 40-50% | Convert to Word, add charts |
| Task 2/3 data | 30-40% | Extract tables, write interpretation |
| Original writing | 10-20% | Investment thesis, projection assumptions, scenario analysis |

Reusing the research spares Claude from rewriting 6-8K words that are already good and maintains quality. It also leaves effort for quantitative interpretation and the thesis, and it keeps the work on actual files handled programmatically.

The financial model differs from the other inputs because two tasks contribute to it. Task 2 creates the modeling tabs and Task 3 adds the valuation tabs, which makes it the single Excel file with all quantitative data needed for assembly. Claude is told to confirm six tabs with the XLSX skill: Revenue Model, Income Statement, Scenarios, DCF, Sensitivity Analysis and Comparable Companies.

The report's DCF (discounted cash flow) Analysis section shows how much explanation must surround the valuation numbers. It describes the methodology, breaks down the WACC calculation, gives a rationale for terminal growth and justifies the terminal margin. It discusses the sensitivity analysis as well and states a DCF value per share.